# Worked example: a refactor from a file, then a fork with a chosen ID

A developer has written refactoring instructions in `refactor.md` and wants to hand them to Claude Code from the shell. After confirming with `claude --version` that the installation is 2.1.0 or later, she pipes the file in:

```bash
cat refactor.md | claude
```

Claude Code 2.1.0 (January 7, 2026) improved reliability for piped input of exactly this kind.

Suppose the refactor involves an in-place edit through `sed`. Release 2.1.0 made such commands render as file edits with a diff preview, so she can read the change as a diff.

Suppose also that one response runs long enough to hit the output token limit. Before 2.1.0 the cut-off produced an error message. That release changed Claude to continue automatically.

Later she wants to try a second approach in a fork, a session branched from an existing one, and she wants to pick the fork's ID herself. Claude Code 2.0.73 (December 19, 2025) added support for custom session IDs when forking. It takes three parts together: `--session-id`, `--fork-session`, and one of `--resume` or `--continue`.

```bash
claude --continue --fork-session --session-id <id>
```

With `--resume` in place of `--continue`, the command looks like this:

```bash
claude --resume <name> --fork-session --session-id <id>
```

In both commands `<id>` stands for the session ID that she chooses, and `<name>` stands for the name of the session being resumed.